While some devices still run an older Claude Desktop on 3P, the Windows values for an MCP server belong in the main body of its `managedMcpServers` entry. Older versions read only the entry's own settings and disregard anything specific to an operating system. A local entry lacking a top-level `command` is dropped by them and by some later versions as well. The setting that those older versions do not honor is `platformOverrides`.